Lockups, concentrated or legacy positions, and environmental, social and governance (ESG) screens are examples of client restrictions that a rebalance memo should show as respected. If no such limits are recorded for the client, the memo says "none on file" instead. Anthropic's Claude for Financial Advisors plugin places this entry under the heading Client Restrictions Honored, numbered 6 in its Rebalance Rationale Memo template.